**Using Claude Code when the terminal install is failing**

Someone whose terminal installation of Claude Code keeps failing can still start working without repairing it first. The fastest route is the Claude Desktop app, where Claude Code needs no install of its own. A paid Claude plan is the condition: after signing in to the app with that plan, the person selects the tab labeled "Code" and uses Claude Code there.